The dashboard of a dance-studio class booker counts twelve Claude accounts disconnected this month, one for every request that returned without an HTTP error. The Claude Console still lists two of those links as active.

The counter measures the wrong thing. For a sign-in connection, the lasting link created by signing in with Claude, the proof of an unlink is in the body returned by `https://auth.claude.com/v1/oauth/revoke`:

```json
{
  "revoked_connection_ids": ["ocon_01HV9Z"]
}
```

An ID in that list names the connection that ended. An empty list means the request unlinked nothing: the connection might have already ended, or the token might not meet the sign-in revocation rules. When the link might still be active, the studio unlinks it in the Claude Console or has the dancer unlink on claude.ai. Signing in with Claude is a Beta Service that can change and might not suit production use.